A retrieval step that overlooks a passage containing the very keyword a user typed is showing a known limit of matching by meaning. The method looks for content that is conceptually close to the question, and it does not focus on whether the text matches exactly. This method is semantic search, the embedding-based approach used in RAG (retrieval-augmented generation) pipelines. According to the Claude Academy course "Claude with Amazon Bedrock", relying on it alone won't always produce the best results, and precise keyword matching calls for a different approach.